Removing the renewal job from the host's schedule is the second half of stopping a replaced beta MCP tunnel that Claude Enterprise teams run on Docker Compose, and it applies to each install of the old tunnel. The first half brings the install down, and it has to be run from the old install's directory so that the new install, `mcp-tunnel-3`, isn't affected. The command for it is:

```bash
docker compose down
```